**My manager asked what our Node service can do about Claude API spend. We use `@anthropic-ai/sdk`. Where should I look first?**

Look at two techniques, both available in the Claude API TypeScript SDK. Prompt caching applies when many requests repeat the same context, such as a long document in the `system` prompt. The first request pays full cost, and later requests pay less for the cached portion. You turn on the automatic form with `cache_control: { type: "ephemeral" }` on `client.messages.create`.

Token counting is the second technique. `client.messages.countTokens` reports a request's input tokens before you send it, and multiplying that count by the model's input price gives an estimated input cost. Caching lowers what repeated context costs, while counting tells you the input size ahead of time.